# Questions and Answers: Boundaries in the anthropic-sdk-rust Codebase

These answers come from the CLAUDE.md contributor guide in Anthropic's anthropic-sdk-rust repository.

**Can library code print to stdout?**
No, it never does. Secrets are also kept out of errors, logs and debug output.

**If a caller passes two conflicting options, is a warning enough?**
It is not; the conflict is an error. One case needs care. If the SDK used to ignore an option, starting to reject it is a breaking change, so the option has to be deprecated first.

**Which code handles retries and redirects?**
The single request loop in `src/dispatch/`, which every method goes through. It also covers headers, deadlines and error mapping. The methods themselves sit on per-resource handles in `src/resources/`, and `src/types/` mirrors that folder with params and models.

**Where may reqwest and tokio be named?**
Only within the `reqwest` and `rt-tokio` features, because the crate builds without either one. The seam to the HTTP client and the timer is `src/transport/`.

**What counts as an example?**
A program that can be run against a real backend. It is limited to the public API and reads its credentials and configuration from the environment.

**May an example keep debug output or work around a problem?**
Neither is allowed.

**When is an example expected?**
Usually whenever a new public helper is added, a helper being hand-written public code built on the generated client.